The `/events/stream` path of a Claude Managed Agents session opens a Server-Sent Events (SSE) connection that is long-lived by design:

```
GET /v1/sessions/{id}/events/stream
```

Session events arrive over it in real time. The server also sends periodic heartbeats, whose purpose is to keep the connection alive. A client that calls this path should therefore expect the response to remain open, unlike the paginated `GET /v1/sessions/{id}/events`, which returns immediately.